**When the report says nobody wrote**

A contractor who installs kitchen cabinets is told that his leads folder is empty this week, though he remembers seeing mail land there. The Gmail inbox traps guide in Anthropic's Small Business plugin says a skill should never report "no messages" on the strength of a single empty label search.

Instead, the guide tells skills to always cross-check an empty result against `list_labels`, which shows how many messages each label holds. If the search returns nothing while `list_labels` says the label has messages, the query is wrong, not the inbox. A known cause is searching by label ID: in the guide's comparison, `label:Label_2` returned 0 threads while `label:Leads` returned 201 for the same label. Rerunning the search by display name is what the guide prescribes before saying anything about an empty folder.